**A mental model for writing Claude prompts**

*My prompts read perfectly to me, but I've worked on this project for two years. Who should I picture as the reader?*

Picture a brilliant but new employee who lacks context on your norms and workflows. That framing applies to current Claude models, including Claude 4.6 and later models and Claude Haiku 4.5: the more precisely you explain what you want, the better the result. Since you know the project too well to notice the gaps, run the key test. Hand the prompt to a colleague with minimal context on the task and ask them to follow it. If they would be confused, Claude will be too.